**Writing the upgrade checklist for a shared SDK wrapper**

A platform engineer at a ticketing company maintains the internal wrapper that every team uses to call Claude. Several teams want stronger models, and she is drafting a short checklist to complete before anyone switches.

For Claude Opus 5.6 (`claude-opus-5-6`), Claude Fable 5.2 (`claude-fable-5-2`) and Claude Mythos 5.2 (`claude-mythos-5-2`, limited to organizations verified through Anthropic's verification programs), two checks come first:

1. **Data retention.** If the organization has a zero data retention (ZDR) arrangement, check the model's data retention requirements before using it.
2. **Breaking changes.** Before moving existing code to the model, check the migration guides for that model's breaking changes.

The first item applies only where a ZDR arrangement exists. The second covers every team here, since all of them have working code built for another model.